**Annotated snippet: retrying a streaming Python tool runner after unparseable tool JSON**

The Claude Python SDK's tool runner (beta) drives the tool-use loop for functions marked with `@beta_tool`. Passing `eager_input_streaming=True` to the decorator makes a streamed request deliver that tool's arguments as they are generated, without the API's buffering and validation.

```python
@beta_tool(eager_input_streaming=True)          # (1)
def post_draft(title: str, body: str) -> str:
    """Save a blog draft."""
    ...

for attempt in range(3):                        # (4)
    runner = make_runner()   # your code: a streaming tool runner using post_draft
    try:
        for item in runner:                     # (2)
            handle(item)     # your code
        break
    except ValueError:                          # (3)
        if attempt == 2:
            raise
```

1. The decorator passes the option through to the tool definition.
2. JSON that the SDK cannot parse at all produces a `ValueError` from the stream iterator, and the runner surfaces it from its own iteration, so the `try` surrounds the loop. Code that streams without a runner puts the entire `with client.messages.stream(...)` block inside the `try`.
3. Only the parse error is caught. `RateLimitError`, `AuthenticationError` and the SDK's other typed API errors must reach the caller; a bare `except` would mislabel an auth failure as malformed JSON.
4. Retries are capped, here at three attempts.

The recovery is a new request because the exception arrives before the `tool_use` block has completed. No `tool_use_id` exists to answer with an error `tool_result`. This applies to the Python stream and to both the Python and TypeScript tool runners.

The handler covers only input that cannot be parsed at all; malformed input often raises nothing, so schema validation is still required.